The ClickFunnels connector is an entry in the Claude marketplace that links Claude to a user's ClickFunnels account. Once the link is in place, the user can work with business data conversationally, asking Claude in ordinary language to view, create and update records. The records that the listing names for this are funnels, contacts, courses and store data.